An administrator may be unable to get the ID of a classic claude.ai project, and without it the beta project tag endpoints have nothing to identify the project by. The project can still be tagged. The administrator can ask someone with the ability to edit that project, who then adds the tag directly in claude.ai.